"If Anthropic approves our client, do we still need our old agreement?" asks a product manager at a firm that makes grant-writing software for nonprofits. She thinks the client's approval might replace everything else.

It doesn't. When end customers (the vendor's customers) apply to Anthropic for zero data retention (ZDR) on Claude Platform, three separate things work together. The vendor's Legacy ZDR arrangement is what provides ZDR in the first place. The Platform Zero Data Retention terms, accepted in the Verification Portal, extend that arrangement to the Covered Models the terms cover. Anthropic's approval then decides which end customers may use ZDR on those models. The grant-writing firm keeps its arrangement, accepts the terms, and gives ZDR on those models only to the clients Anthropic has approved.